*Client application is not authorized for this resource* is the message that the remote Microsoft 365 connector in Claude Desktop on 3P returns until Anthropic updates its allowlist with the organization's IDs. Sign-in succeeds during that period, so a working login does not show that allowlisting is finished. The allowlist needs the Directory (tenant) ID and the desktop client app's Application (client) ID, sent to the Anthropic representative by email or in a support ticket.